Knowing what a set of organization rate limits applies to means reading the object that names its group. In the Claude API's beta List Organization Rate Limits response (`GET /v1/organizations/rate_limits`), that object takes one of six forms: `BetaOrganizationRateLimitWebSearchGroup`, `BetaOrganizationRateLimitSkillsGroup`, `BetaOrganizationRateLimitFilesGroup`, `BetaOrganizationRateLimitTokenCountGroup`, `BetaOrganizationRateLimitBatchGroup` or `BetaOrganizationRateLimitModelGroup`. Whichever form it takes, it appears in the `group` field of each `BetaOrganizationRateLimit` entry in `data`.